Whenever Adaeze, a wedding photographer, finishes a class, she cannot say whether her thinking shifted, because she no longer remembers what she believed going in. With a subject as charged as AI, she wants a before-and-after record.

The Claude Academy course "AI Fluency for Creative Work" builds one in. Its first lesson contains an exercise called the "Starting Position Snapshot," in which learners capture where they stand on AI before working through the course. Adaeze would write a few honest notes: her current relationship to AI in her photography, the concern that resonates most with her, and one sentence on what she wants to be able to do by the end. She should keep those notes, because learners return to the snapshot in the final lesson to see what changed.